`inputRequests` keys identify the server-to-client requests that an asynchronous MCP task is waiting on, and SEP-2663 (the Tasks Extension proposal created 2026-04-27) gives clients two recommendations about them. Clients SHOULD deduplicate the keys across consecutive `tasks/get` polls, so that one request is not presented to the user or the model more than once. Clients SHOULD also track the keys to avoid responding to a request more than once. The proposal is Final and kept as a historical record, with the current Model Context Protocol specification as the authoritative reference.